`sandbox.filesystem.ask`, available in Claude Code v2.1.354 or later, holds paths that sandboxed commands can use only after you approve them at a permission prompt. An approval lasts for the current session. The prompt may also offer **always**, and choosing it saves an allow rule. That saved rule can be deleted in `/permissions`.